Most turns in a catering planner are quick menu swaps, but costing a 300-guest banquet needs deeper work. The developer changes the request's top-level `effort` for those turns and finds the cached conversation reprocessed.

A top-level `effort` change invalidates the Claude API messages cache, the cached conversation history. Per-message effort, under the beta `mid-conversation-output-config-2026-07-01`, changes effort for later turns without that invalidation. It is an empty system message appended to `messages`:

```json
{"role": "system", "content": [], "output_config": {"effort": <level>}}
```

Subject to platform availability, it works on Claude Fable 5.1 and 5.2, Claude Mythos 5.1 and 5.2, Claude Opus 5, 5.5 and 5.6, Claude Sonnet 5.5 and 5.6, and Claude Haiku 5.5 with thinking on. The planner adds the message after everything already sent and keeps it in place on later requests.